In Portfolio mode, the `modernize-assess` command of Claude Code's code-modernization plugin collects these metrics for each system: SLOC and dominant language (from `cloc --csv`, else `scc`, else `find` + `wc -l`); file count; complexity, measured the same way everywhere as `scc`'s per-file complexity summed and divided by KSLOC, along with the most complex single file; dependency freshness, meaning the age or pinned-version count of the manifest; documentation coverage; and the COCOMO index. Documentation coverage looks at source files whose opening comment describes the file, not just a license, and at whether architecture docs are present.